**Five mistaken beliefs about GitHub in Claude Managed Agents, corrected**

GitHub access in Claude Managed Agents is a beta capability (header `managed-agents-2026-04-01`). These assumptions about it are wrong.

**"One session means one repository."** A session's `resources` array (`Resources` in C# and Go) accepts several `github_repository` entries. A web product can mount its frontend at `/workspace/frontend` and its backend at `/workspace/backend`, with each entry carrying its own `url`, `mount_path` and `authorization_token`.

**"A forgotten repository can be attached later."** It cannot. Repositories are attached for the lifetime of the session. A running session supports listing its repository resources and rotating their tokens, while a different set of mounted repositories calls for a new session.

**"The developer has to script the branch and commit steps."** With the GitHub MCP server declared on the agent, the agent can create branches, commit changes and push them. The developer asks in ordinary language through a `user.message` event, for example "Fix the type error in src/utils.ts, commit it to a new branch, and push it."

**"Repositories and GitHub tools are all the agent can have."** Files can be mounted in the sandbox next to the repositories, and the MCP connector links further MCP servers that supply additional tools.

**"The GitHub feature has its own, looser data terms."** GitHub access is not eligible for HIPAA, a status shared by all Managed Agents sub-features. It is also not eligible for zero data retention (ZDR). The single ZDR exception is self-hosted Managed Agents under Legacy ZDR.